**Design note: what waited and what kept running in Claude Code 2.1.281**

Three changes in Claude Code 2.1.281 (September 23, 2026) concerned the moments when a session pauses. One added a wait and two avoided an interruption.

**A wait was added for classifier review.** Auto mode uses a classifier to review actions, and that review can run server-side. Where it did, the release made read-only and sandboxed shell commands wait for the result as well. A command that the review flagged was blocked. The change was stated only for setups with server-side review.

**Running tools survived an urgent message.** Send now is the action bound to ctrl+enter and to ctrl+x ctrl+s. It used to cancel the turn. After the change it moved any running tools to the background, so a developer could send a correction during a long test run without cancelling the turn.

**No dialog was left waiting on an unconfirmable browser flow.** The release added MCP URL-mode elicitation, which let a Model Context Protocol server ask Claude Code to open a browser-based flow. It applied to 2026-07-28 protocol connections. Some servers have no way to confirm that the flow has completed, and for those Claude Code left no waiting dialog on screen.